The owner of a small advisory practice keeps contacts in two systems and dislikes clicking "approve" over and over to file one prospect's documents. Step 5 of the prospect-intake skill in Anthropic's Claude for Financial Advisors plugin asks for approval once. After the three outputs are ready, namely the Prospect Summary (A), the Analyst Handoff (B) and the What-to-Expect Memo (C), Claude is to show one summary of the planned action in the CRM, the firm's contact database. The plan is either to attach A, B and C to the existing contact or opportunity already confirmed as the prospect's, or to create a new contact and attach them there. A single confirmation covers the whole batch, with no separate approval per document. If more than one CRM is connected, as in this practice, the target is the one the advisor named as book of record.